**Our shared skills are in a private GitHub repo. Submodule, or something simpler?** *Several `ant apply` projects need them, and I don't want surprise updates.*

Reference the skill by URL in the agent file:

```yaml
skills:
  - https://github.com/<owner>/<repo>/tree/<branch>/<dir>
```

`ant apply` downloads that directory and uploads it as a skill to the Claude API. For a private repository, set `GITHUB_TOKEN`. The same URL form works for a directory of Anthropic's open-source `anthropics/skills` repository.

Updates happen when you ask for them. Although the URL names a branch, the skill is pinned to the commit that was resolved, and later pushes to the branch aren't picked up until you run `ant apply` with `--upgrade`.